**Investigating Claude Code memory yourself**

To track down what is holding memory in Claude Code, first read the summary that `/heapdump` prints. Mostly native memory lies beyond what the heap snapshot can show, and the summary's leak indicators are what your report should include. Mostly JS heap memory can be inspected directly by sorting on retained size. For that, load the private `.heapsnapshot` file in Chrome DevTools through Memory → Load.